**Explainer: telling apart the two tokens in Workload Identity Federation**

Workload Identity Federation (WIF) on Claude Platform involves two tokens with different issuers and different jobs. One goes into the exchange at `POST /v1/oauth/token`, and the other comes out.

**The input: the identity token.** Your identity provider issues this JWT, which looks like `eyJhbGciOiJSUzI1NiIs...`. The Anthropic SDK can get it in two ways. `ANTHROPIC_IDENTITY_TOKEN_FILE` gives a filesystem path such as `/var/run/secrets/anthropic.com/token`, and the SDK opens that file afresh for every exchange, which keeps a projected token current as it rotates on disk. `ANTHROPIC_IDENTITY_TOKEN` carries the JWT text itself and is meant for platforms that deliver the token as an environment variable, not a file.

**The output: the access token.** Anthropic returns this short-lived token in a standard OAuth 2.0 response (RFC 6749 §5.1) with four fields:

- `access_token`, a string prefixed `sk-ant-oat01-...`
- `token_type`, a string that is always `Bearer`
- `expires_in`, an integer giving the seconds until expiry
- `scope`, a string naming the OAuth scope granted

The access token is the one presented on later requests:

```http
Authorization: Bearer sk-ant-oat01-...
```

**What sits between them.** The federation rule that matches the exchange decides what the output token is. It sets the granted scope and the service account the token acts as. A caller may add `service_account_id` to the request, or set `ANTHROPIC_SERVICE_ACCOUNT_ID`, but neither is required, and the value must equal the `svac_...` ID of the account that the rule already targets. Naming a different account is not a way to change the token's identity.